**Trusted origins for plugin marketplaces**

A trusted origin, in Claude Desktop on 3P, is the origin of your inference gateway or your bootstrap server. A `url` marketplace (a `marketplace.json` plugin catalog hosted over HTTPS) that is served from one of them can install individual plugins automatically, and it needs no pin such as `manifestSha256` to do so. The choice is made per plugin inside `marketplace.json`. Served from any other origin, those per-plugin preferences are ignored by Claude Desktop.